**Q: No deadline, no complaints about outliers, and nobody has given me a number to hit. What gets measured when I optimize my Claude app's latency?**

The typical wait, which is the median (p50): the middle request, with half faster and half slower. No target is set either. `/claude-api latency-optimize` states both as assumptions instead of holding up the work for an answer. Three things change that default: you mention slow outliers, you have a deadline, or you state a target. If one of those applies later, say so. A numeric target can go in the free-text answer to the questions it asks about restrictions on cost, quality, metric and which requests count.